The agri-mcp.tcit.cl connector lets Claude maintain catalogs in AGRI, a cloud farm-management platform used by agricultural operations across Latin America. Its Claude marketplace listing names seven of them: employees, products, providers, paddocks, warehouses, cost centers and task types. Claude makes changes to these catalogs with the permissions of whichever AGRI user is connected.